**Q: New to this. My Claude Code hook script just looks for the word "sudo" in a command and blocks it. How would I say that as a prompt?**

The plugin-dev toolkit's hook migration guide covers this case under the pattern name "String Contains → Natural Language". The starting point is a bash substring check followed by `exit 2`:

```bash
if [[ "$command" == *"sudo"* ]]; then
  echo "Privilege escalation" >&2
  exit 2
fi
```

In a prompt-based hook, where an LLM evaluates written criteria, that block is replaced by a sentence:

```
"Check for privilege escalation (sudo, su, etc)"
```

The script matches only the literal string `sudo`. The prompt names the concern, privilege escalation, and lists `sudo` and `su` as examples of it.